A backend engineer named Tomasz keeps two descriptions of the same data in his Model Context Protocol (MCP) server: a zod schema that tells clients what his tool returns, and a hand-written TypeScript interface for his own code. Last week he renamed a field in one and forgot the other.

He needs only the schema. In a server built with the TypeScript MCP SDK (2.0.0 or higher), `z.infer` derives TypeScript types from the zod output schemas, so the compiler checks that the tool code returns matching data. This shortened version of the official weather server example shows both forms:

```typescript
import * as z from "zod/v4";

const alertsOutputSchema = z.object({
  alerts: z.array(z.object({ event: z.string(), area: z.string() })),
});
const forecastOutputSchema = z.object({
  latitude: z.number(),
  longitude: z.number(),
});

type Alert = z.infer<typeof alertsOutputSchema>["alerts"][number];
type Forecast = z.infer<typeof forecastOutputSchema>;
```

`Forecast` is the whole result, while `["alerts"][number]` picks out the type of a single list item.